**Some invoices have no PO number, yet Sonnet 5.6 fills one in anyway when I use a JSON schema. Why?**

Your schema probably requires a value that the invoice text doesn't contain. With structured outputs or strict tool use, Claude Sonnet 5.6 can then invent a value or fail to match the schema.

Fix it in the schema by allowing `null` for that field, for instance with a null branch in `anyOf`:

```json
{ "anyOf": [{ "type": "string" }, { "type": "null" }] }
```

A prompt instruction asking for `null` isn't enough by itself; the schema has to permit it. Do this for each value that your input text might lack.